**My pipeline hands Claude's structured output to tools. How do I know when the output didn't conform to my schema, and what should happen then?**

Check the response's `stop_reason`, the Claude API field that explains why generation stopped. The value `schema_enforcement_failed` means the output never matched the schema you supplied. Two rules follow: discard that output, and run no tools from it.

Put the check ahead of any parsing or tool execution, as in this Python helper:

```python
def usable_content(response):
    if response.stop_reason == "schema_enforcement_failed":
        return None  # discard the output, run no tools
    return response.content
```

The stop reason that tells you to execute a tool is a different one, `tool_use`. A response ending in `schema_enforcement_failed` should never reach your tool-running code.